The complete parsing example in Anthropic's plugin-settings skill, part of the plugin-dev toolkit for Claude Code, treats a missing settings file as a normal case. When the file test succeeds, hard-coded defaults are assigned and the script carries on:

```bash
if [[ ! -f "$SETTINGS_FILE" ]]; then
  # Use defaults
  ENABLED=true
  MODE=standard
  MAX_SIZE=1000000
else
```

Here `SETTINGS_FILE` holds the path of the `.local.md` settings file, and the three values are sample defaults. The `else` branch parses the file when it exists.